Pillar 1, Risk calibration, belongs to the in-house path of the litigation-legal `/cold-start-interview` skill in anthropics/claude-for-legal. When the user shares no risk-calibration document, it runs through six topics: risk appetite, severity × likelihood, materiality thresholds, settlement authority, plain-English escalation and insurance profile. It closes with this offer: "If you didn't upload a risk-calibration memo, want me to write your risk calibration and authority ladder up as a standalone memo you can share and maintain?"